`_meta` is the per-request metadata field where SEP-2575 (created 2025-06-18, Final) places Model Context Protocol (MCP) values that the initialization handshake used to negotiate. Those values are `protocolVersion`, `clientInfo`, `roots`, `logLevel` and `clientCapabilities`, and they sit under the `io.modelcontextprotocol/` namespace. The placement follows the specification's allowance for "purpose-specific metadata" reserved by definitions in the schema. The SEP is a historical record: a later change, PR #3002, made `io.modelcontextprotocol/clientInfo` optional, and the current MCP specification is authoritative.